# Five misconceptions about Claude's Covered Models

A Covered Model requires 30-day data retention unless the organization qualifies to use it with zero data retention (ZDR).

**"Only the Mythos family is affected."** The designation applies to Claude Mythos 5.2, 5.1 and 5, and also to Claude Fable 5.2, 5.1 and 5 and to Claude Opus 5.6.

**"Every customer has to change a setting."** A Claude API organization with standard data retention already satisfies the 30-day rule. The workspace setting matters to organizations with legacy zero data retention (Legacy ZDR), which can enable 30-day retention for a workspace and use Covered Models there.

**"Legacy ZDR has one rule for all of them."** It has two. The Claude Fable and Claude Mythos versions above are unavailable under Legacy ZDR without Anthropic's express authorization. For Claude Opus 5.6, the organization checks whether it is eligible.

**"A 404 from Claude Mythos 5.2 means retention is off."** That is one of two possibilities. On the Claude API, the Claude Mythos models return a 404 `not_found_error` when the retention requirement isn't met, but missing access to the model can produce a 404 too. Have the account team confirm access first, and turn on retention only afterward.

**"A cloud provider's platform avoids the requirement."** The 30 days apply wherever Covered Models are offered. What differs is custody of the retained data. For the Claude API, which here includes Claude Platform on AWS, Anthropic handles it. With Amazon Bedrock and Google Cloud's Agent Platform, it remains inside the cloud provider's environment, and the enablement steps are in that platform's documentation.